The step from smart autocomplete to something that could take on real problems came in November/December for Spotify's Niklas Gustavsson. A rough description of what he wanted was enough, and little prompt engineering was required. Speaking to Boris Cherny on Office Hours about his own coding, as distinct from Spotify's earlier automation work, Gustavsson said the model behind that breakthrough moment was probably Opus 4.5.